`claude_project_ids`, `claude_chat_ids`, `plugin_ids` and `skill_ids` are optional string arrays on the Claude Compliance API's `org_user_shares_retained` activity, which GET `/v1/compliance/activities` returns when a member's shares were kept after the member left or was removed. They hold tagged IDs of still-shared projects, chats, plugins and skills. The four lists contain at most the first 50 resources between them, so `resource_count`, the number of distinct still-shared resources, can exceed the number of IDs listed. The `truncated` boolean is true when the lists omit some still-shared resources or when the counts stopped at their limit.